`research-read` is the dispatch type that the `/pre-meeting` skill in Anthropic's Claude for Financial Advisors plugin uses for the research platform (source 9 in the skill's list, for example Capital Group). The other data sources use `source-extract`. Timing depends on where a topic came from. For a topic the advisor named, the research dispatch goes out in the same message as the main data pull; if Claude is still waiting to hear which overlapping system is the book of record, it waits too and goes out with the overlapping reads. For a topic the pull uncovered, it goes out once the pull is back.